**Questions and answers on the agents in Chronograph GP**

*How many agents does the Chronograph GP plugin for Claude include, and what are they called?*
There are six: `chronograph-budget-vs-actuals-variance`, `chronograph-fund-quarterly-review-pack`, `chronograph-gp-analyst`, `chronograph-markup-markdown-brief`, `chronograph-portfolio-company-one-pager` and `chronograph-tvpi-attribution-by-company`.

*Which agent covers several kinds of work end to end?*
That is `chronograph-gp-analyst`, the orchestrator for GP (general partner) portfolio and fund analysis. Among the things it builds are portfolio-company one-pagers, quarterly updates for LPs (limited partners), fund quarterly review packs, markup/markdown briefs and TVPI (total value to paid-in capital) attribution.

*How does the budget vs. actuals agent compare results with plan?*
The `chronograph-budget-vs-actuals-variance` agent relies on the Scenario field in Chronograph company metrics. Through that field it compares portfolio company actuals to plan, and it flags the companies that are off plan.

*What format does the one-pager agent produce?*
Described in the marketplace listing as a "GP report builder", `chronograph-portfolio-company-one-pager` generates fully styled, self-contained HTML. Its documents for private equity portfolio companies include one-pagers, investor reports and LP quarterly updates.

*Must the one-pager agent fetch live data?*
No. It has two possible inputs: data fetched live through the Chronograph MCP (Model Context Protocol) connection, or an Excel model that has been uploaded.